Requests to the Claude Code Analytics API, which reports daily Claude Code productivity metrics for organizations on the Claude Platform, carry a Console Admin API key in the `x-api-key` header. This cURL call reads the key from the `ANTHROPIC_ADMIN_KEY` environment variable, sends `anthropic-version: 2026-10-21`, and sets the `starting_at` query parameter to `2025-09-08`:

```bash
curl "https://api.anthropic.com/v1/organizations/usage_report/claude_code?starting_at=2025-09-08" \
  -H "anthropic-version: 2026-10-21" \
  -H "x-api-key: $ANTHROPIC_ADMIN_KEY"
```